**Q: I thought streaming on the Claude Messages API was only for plain text answers. My app gives Claude tools, so am I stuck showing a spinner?**

No. Streaming isn't limited to text replies: when your app gives Claude tools, tool calls can be streamed as well. Claude Academy teaches this in the lesson "Streaming tool calls: No more frozen spinners," part of the course Tool use with the Messages API. One boundary is worth knowing if you also handle interruptions. Resuming a broken stream by sending back the saved text and asking Claude to continue works for text only, on Claude 4.6 and later models, so it doesn't extend to tool calls.